**Giving a Managed Agents agent a skill you created**

To make one of your own skills available to a new Managed Agents agent, identify it by its tagged ID, which looks like "skill_01XJ5..." and must be between 1 and 64 characters long. That ID goes in `skill_id`, inside an object in the `skills` array whose `type` is `"custom"`. You can add `version` as a string, set it to null, or leave it out. The request goes to the Claude API's beta Create Agent endpoint (`POST /v1/agents`, header `anthropic-beta: managed-agents-2026-04-01`). This fragment shortens the ID:

```json
{"type": "custom", "skill_id": "skill_01XJ5...", "version": null}
```